`"stop_reason": "compaction"` identifies a Claude API response that delivers a summary from on-demand compaction, the beta enabled by `compact-2026-09-04`. The response's `content` holds exactly one item, a `compaction` block containing the summary. Neither a reply nor any thinking comes with it. The relevant fields look like this, with the text shortened:

```json
{
  "content": [
    { "type": "compaction", "content": "Summary of the conversation: ...", "signature": "EuYBCkQY..." }
  ],
  "stop_reason": "compaction"
}
```